**Destroying `anthropic_workspace_service_account` and `anthropic_telemetry_destination`**

`anthropic_workspace_service_account` represents a service account's place in a workspace in the Anthropic Terraform provider. Running `terraform destroy` on it removes the account from that workspace, with one exception: in the organization's default workspace, the only effect is that the account's role goes back to `workspace_user`. `anthropic_telemetry_destination` is simpler. It manages an OpenTelemetry destination, and a destroy deletes that destination.